**Why a short project file suits Claude Code**

Anything placed in Claude Code's project configuration file enters its context every time, which is why Anthropic recommends brevity there. Its November 25, 2025 guide advises against trying to cover everything from the start. For teams with more to document, the guide offers one approach: break the material up into separate markdown files, then point to those files from the main one. The main file in question, which supplies Claude with project context, is CLAUDE.md.